A Claude Messages API request that specifies fast mode, a thinking type or an effort level may be answered without that setting, and no error says so. This occurs when the requested model declines and the model taking over doesn't have the setting, in which case its own default applies. An app that depends on one of these settings should check which model answered. The silent change is a behavior of server-side fallback, the beta feature enabled with the `fallbacks` field.